# Worked example: an MCP server that is missing from a second project

Dana uses the Claude Code CLI in two repositories. In the first she adds a Model Context Protocol (MCP) server, which gives Claude Code extra tools:

```bash
claude mcp add --transport http claude-code-docs https://code.claude.com/docs/mcp
```

Claude Code replies with `Added HTTP MCP server claude-code-docs with URL: https://code.claude.com/docs/mcp to local config` and then a `File modified:` line that shows which configuration file it wrote.

Later she starts Claude Code in the second repository and finds the server inactive there. The confirmation message explains why. The words `local config` mean the server belongs to her alone and to the project where she added it. A different project doesn't get it. Because she wants the server in all her projects, she needs user scope, which registers a server once for every project. She adds it again and passes `--scope user` to `claude mcp add`.

In the second repository she runs `claude mcp list` and notices two other servers that aren't ready, each for a project-specific reason.

One shows ``⏸ Pending approval (run `claude` here and approve when asked)``. It is a project-scoped server that she has not yet approved. She starts `claude` in that directory and approves it when asked.

The other shows `⊘ Disabled for this project (re-enable via /mcp)`. The project's `disabledMcpServers` list has turned it off for this project. As the status text says, she can re-enable it with the `/mcp` command, which runs inside a `claude` session.